**Where MCP tasks run in the cloud**

MCP tasks, long jobs that a Model Context Protocol server runs itself, work in the cloud through claude.ai connectors that support them. Tool calls can become tasks in four places:

- Claude Code cloud sessions you start yourself in Anthropic-hosted environments
- Claude Code cloud scheduled tasks that you create yourself and run in Anthropic-hosted environments
- New sessions started with the **Cowork** option in the message box that run in the cloud
- New chats in the unified Claude experience on Pro, Max, Ultra, Team, and Enterprise plans